# Worked example: counting linked billing failures for a dashboard in Python

A developer wants metrics for `/v1/messages` requests billed to customers through linked billing (Claude Platform OAuth, beta). She tracks two `403` codes, `user_profile_not_billable` and `linked_billing_required` (Anthropic has limited the organization to billing customers), and two `402` codes, `linked_organization_spend_limit_reached` and `linked_organization_billing_unavailable`.

In the Anthropic Python SDK, `PermissionDeniedError` covers a `403` and `PaymentRequiredError` covers a `402`, and each exposes `error_code`. Counting only those undercounts, because a streamed reply cut by `linked_organization_billing_unavailable` has status `200` and the `402` class doesn't catch it. The failure arrives as an `error` event, so she also checks its parsed error object:

```python
def is_billing_cutoff(error: dict) -> bool:
    return (
        error.get("type") == "billing_error"
        and error.get("details", {}).get("error_code")
        == "linked_organization_billing_unavailable"
    )
```

She labels these cutoffs separately for cost reporting. Nobody is charged for the reply that was cut, yet the request may not be free: the customer pays for any step completed earlier, such as Claude's turn before a web search.

The dashboard soon shows a spike of `user_profile_not_billable` for customers who all appear as **Linked**. A colleague had turned off operator-only authentication. With that setting off, only a customer's own access token can bill that customer, and the service still authenticated with its service account alone. The repair depends on what is stored for each customer:

- A valid access token: send the request with it.
- An expired access token: refresh the OAuth tokens, then send.
- No refresh token, or a refresh that returns `invalid_grant`: link the customer again.